`claude_code_self_hosted_runner_session_idle_seconds{session_id,client_platform}` is a per-session Prometheus gauge of the seconds since a session went idle. It comes from the Claude Code self-hosted runner, the process that executes cloud sessions on your hosts, and its labels identify the session and the platform it originated from. The gauge is useful for terminating sessions that are stuck on an unanswered permission prompt. Self-hosted environments are in public beta on Team and Enterprise plans.